A purchasing coordinator downloads monthly statements from a supplier's web portal by hand, and a developer offers to automate it with Claude. His plan begins with building a complete virtual desktop, opening a browser inside it and having Claude click around on screenshots of the whole screen.

That plan describes computer use, the feature that lets Claude operate desktop software through its windows and buttons. It is more than this job calls for, because every step happens inside web pages. For a task that stays inside web pages, the browser use tool is the closer fit. It reads and acts on the page itself and needs no full desktop. Computer use is meant for software that has no MCP server, API or command line, such as an old program that offers only windows and buttons.